Remove a Telemetry Destination Workspace, a beta Claude API endpoint, can be called with curl against `api.anthropic.com`. The command uses `-X DELETE`, sets `anthropic-version` to `2026-10-21`, and sends the API key as a bearer token. `$DESTINATION_ID` is the telemetry destination and `$WORKSPACE_ID` is the workspace being taken off its list.

```bash
curl https://api.anthropic.com/v1/organizations/telemetry_destinations/$DESTINATION_ID/workspaces/$WORKSPACE_ID \
    -X DELETE \
    -H 'anthropic-version: 2026-10-21' \
    -H "Authorization: Bearer $ANTHROPIC_API_KEY"
```